A project pinned to Claude Sonnet 4.6 can't adopt the `computer_toolset_20260801` toolset for desktop control, and the same limit holds for Claude Opus 4.7, Claude Opus 4.6 and Claude Opus 4.5. Requests to these models must carry a beta header; `computer-use-2025-01-24` and `computer-use-2025-11-24` are the headers listed for the computer use tool. The single tool version through which these four models support computer use is `computer_20251124`.